One entry is enough to hand a new agent all of the built-in tools in Claude Managed Agents (beta), from `bash` to `web_search`. The tools start out enabled as soon as the toolset is included in the agent configuration, though Amazon Bedrock lacks web fetch and web search. When creating the agent, add an object to `tools` whose `type` names the toolset, `agent_toolset_20260401`:

```json
{
  "tools": [{ "type": "agent_toolset_20260401" }]
}
```